Jonas, a contractor, pasted his client's configuration server address into Claude Desktop's Settings. The server hands out a custom Bedrock endpoint, yet his app kept using the provider's standard one.

He had not yet answered a consent question. Claude Desktop v1.30096.1 (2026-08-13) extended the `trustBootstrapDelivery` consent prompt, already shown for `inferenceGatewayBaseUrl`, to `inferenceBedrockBaseUrl` and `inferenceVertexBaseUrl`. The change affected only users who entered the URL of the bootstrap server (the server that delivers remote configuration) themselves, in Settings or in a local config file. These users are asked once, and again if the endpoint changes, to allow a Bedrock or Vertex endpoint that the server delivers. Until they allow it, the provider's default endpoint is used.

Jonas allows the endpoint, and it takes effect. Managed deployments, where device management sets the bootstrap URL or `trustBootstrapDelivery: true` is configured, saw no change.